Reading a trend off a chart image and pulling the content out of a photographed form are both jobs for vision, Claude's image understanding capability, which every Claude model supports. Developers seeking best-practice techniques for tasks like these have a dedicated resource with tips on them. It is the multimodal recipe in the Claude cookbook, found at https://platform.claude.com/cookbook/multimodal-getting-started-with-vision.